Major changes in a Zoom SDK upgrade should each get a dedicated step, whereas patch and minor jumps can often share one. A plan built this way moves from the current version to the next safe checkpoint, then from that checkpoint to the next major boundary, and repeats until it reaches the latest version. These steps are called hops in the SDK Upgrade Workflow of the partner-built Zoom plugin for Claude.